Paying more once in order to pay much less on later reads is the shape of prompt caching costs on Claude Sonnet 5.6. Against a base input price of $2 per million tokens, a cache write is dearer: $2.50 per million for the 5-minute option and $4 per million for the 1-hour option. A cache read then drops to $0.10 per million, or 5% of base input, a ratio that varies from one Claude model to another.